`com.fasterxml.jackson.annotation.JsonClassDescription` describes a tool class as a whole in the Anthropic Java SDK, and `com.fasterxml.jackson.annotation.JsonPropertyDescription` describes one of its parameters. Both come from Jackson, and both add text to the JSON schema that the SDK derives from the class. The class must be top-level or a `static` nested class. In this weather tool, the `unit` parameter is an enum.

```java
import com.fasterxml.jackson.annotation.JsonClassDescription;
import com.fasterxml.jackson.annotation.JsonPropertyDescription;

enum Unit { CELSIUS, FAHRENHEIT }

@JsonClassDescription("Get the weather in a given location")
static class GetWeather {

    @JsonPropertyDescription("The unit of temperature")
    public Unit unit;
}
```